Copying infrastructure templates from a sister team seemed like a shortcut for the developer of a weather-briefing tool for airlines. The templates create an Amazon S3 bucket and an AWS KMS key, but the tool reaches Claude through Claude Models on Google Cloud (Anthropic managed).

Those resources are in the wrong cloud. The goal is Enterprise Frontier Safeguards (EFS), a beta that gives eligible organizations Zero Data Retention, with Sealed Safety Data (prompts, responses and model reasoning, encrypted in Anthropic's format) written to storage that they own. For EFS on Claude Models on Google Cloud (Anthropic managed), the bucket is in Google Cloud Storage, and customer-managed encryption keys (CMEK) are in Google Cloud KMS.

The developer creates both in Google Cloud. Before attaching the key, he checks which features it turns off, because attaching a key is permanent.